Context editing carries a zero data retention (ZDR) status of eligible, with a qualification: restrictions apply to Covered Models. The edits that this beta Claude API feature performs, namely tool use clearing and thinking clearing, are applied in real time. In requests, those two kinds of edit correspond to the strategies `clear_tool_uses_20250919` and `clear_thinking_20251015`, both enabled by the `context-management-2025-06-27` header.